A biology graduate student writes analysis scripts by day and late into the evening. He wants a warm, pale workspace when the Claude desktop app is in light mode and a deep, dark one otherwise, and he does not know where to begin.

The starting point for theming Claude Code on desktop is a request in conversation. He opens a local session in the Code tab and asks Claude to make a mod, an add-on that can change how the Code tab looks. The Claude changelog's own example fits his goal: cream in light mode and dark brown in dark mode. His message might read, "Make a mod with cream in light mode and dark brown in dark mode." Because this changes colors, he needs Claude Code 2.1.324 or later.